The "Claude for nonprofits partnership guide for all users" is a self-paced guide on Claude Academy. It is meant for nonprofit staff and has two goals: helping them build confidence with Claude, and helping them discover practical applications for their own role. Claude Academy lists it under "Start here" in the Claude for nonprofits collection, next to "Getting started with Claude for nonprofits" and "AI Fluency for nonprofits".